**What the Claude Enterprise sign_out call ends and what it leaves alone**

A beta Admin API endpoint, announced in Anthropic's Claude changelog on Nov 5, 2026, lets a Claude Enterprise organization sign out one of its members with a single call:

```
POST /v1/organizations/users/{user_id}/sign_out
```

The table compares the items that the call ends with the items that it does not.

| Item | Result of the call |
|---|---|
| Sign-in sessions, on every browser and device | Ended |
| Trusted devices | Ended |
| The member's OAuth tokens for the organization | Ended |
| API keys | Not ended |
| Cloud sessions already running | Not ended |
| Scheduled routines | Not ended |
| Membership in the organization | Kept |

The first three rows are the purpose of the endpoint. Anthropic's examples of when to use it are a laptop that has gone missing and an account that looks wrong, and in both cases one request covers all of the member's browsers and devices.

The next three rows carry a warning. Because API keys, running cloud sessions and scheduled routines are outside the reach of the call, the changelog says to check them separately.

The last row separates a sign-out from a removal. The member is still in the Claude Enterprise organization afterward and is able to sign back in immediately.